`BetaSpendLimitAutoRaise` is an object in the Claude API's beta Spend Limits API that describes an automatic raise on a per-user spend limit. The raise is set when a member's spend-limit increase request was approved automatically. Anthropic reverts the limit some time after `expires_at`, with one exception: the revert does not happen if the limit is set to a different amount first.